# Design note: declaring environment and tools in Agent Skills frontmatter

A team maintains two skills in the Agent Skills format, where each skill is a directory whose `SKILL.md` begins with YAML frontmatter. This note records which optional fields each skill uses.

**Skill one: PDF processing.** It has no special environment requirements, so it omits `compatibility`, as most skills do. It records a license and two extra properties. The keys `author` and `version` are indented under `metadata`, and the version appears as the quoted string `"1.0"`:

```markdown
---
name: pdf-processing
description: Extract PDF text, fill forms, merge files. Use when handling PDFs.
license: Apache-2.0
metadata:
  author: example-org
  version: "1.0"
---
```

**Skill two: repository tooling.** It relies on system packages and the network, which is the situation `compatibility` exists for. When present, the field holds between 1 and 500 characters describing requirements such as the intended product, packages or network access. The team adds two lines to this skill's frontmatter:

```yaml
compatibility: Requires git, docker, jq, and access to the internet
allowed-tools: Bash(git:*) Bash(jq:*) Read
```

The two fields answer different questions. `compatibility` describes what the environment must provide. `allowed-tools` lists the tools that are pre-approved to run, written as one space-separated string, here with three entries.

**Known risk.** `allowed-tools` is experimental, and support may vary from one agent implementation to another, so the team does not assume that every agent treats the list the same way.

**Other wording considered.** Had the requirement been a product or a language runtime, `compatibility: Designed for Claude Code (or similar products)` or `compatibility: Requires Python 3.14+ and uv` would express it.